**Q: I'm generating the `configs` object for Claude's browser toolset from a settings file. What will validation accept? Must I list every tool?**

You don't have to. On the Messages API client toolsets, `browser_toolset_20260801` and `computer_toolset_20260801`, `configs` is keyed by the name of a member (one of the tools in the set), and omitted members keep their defaults. An absent value, `{}` and a restated default are all equivalent.

Each value accepts only `enabled` and `defer_loading`:

```json
"configs": {
  "javascript_exec": { "enabled": true }
}
```

Three things are rejected: an unknown member name, any other field in a member's value, and a `configs` that disables every member. If your settings turn everything off, have the generator drop the toolset entry from `tools` altogether.